Every time Hana reruns her notebook, she comments out the cell that sets up her vector store and uncomments it on a fresh account. She is a data analyst prototyping a Claude agent that answers from AI research papers, and she wants one cell that runs either way.

The Claude Cookbook tutorial "Claude RAG agents with LangChain v1" (March 14, 2024; Python, `pinecone-client==3.1.0`) guards creation with a check: it makes the Pinecone index, a searchable store of embedding vectors, only if no index with that name exists yet.

```python
index_name = "claude-3-rag"

if index_name not in pc.list_indexes().names():
    pc.create_index(
        index_name,
        dimension=len(vec[0]),
        metric="dotproduct",
        spec=spec,
    )
```

Here `pc` is the `Pinecone` client, `vec` is a sample embedding from Voyage AI's `voyage-2` model (length 1024), and `spec` is `ServerlessSpec(cloud="aws", region="us-west-2")`. On the first run the index shouldn't exist, so it is created; later runs skip the block.